# Choosing the URL and credentials for a Claude file upload

The Upload File call (`POST /v1/files`) has a curl form for each of four platforms. All four send `Content-Type: multipart/form-data`, `anthropic-version: 2026-10-21` and `-F 'file=@/path/to/file'`. They differ in the URL, the authentication header and where a workspace ID goes, if one is given.

**Calling the Claude API directly?** Post to `https://api.anthropic.com/v1/files` with `Authorization: Bearer $ANTHROPIC_API_KEY`.

**Using Claude Platform on AWS?** The host contains your region: `https://aws-external-anthropic.$AWS_REGION.api.aws/v1/files`. Authenticate with `Authorization: Bearer $ANTHROPIC_AWS_API_KEY`, and name the workspace in a header, `anthropic-workspace-id: $ANTHROPIC_AWS_WORKSPACE_ID`.

**Using Google Cloud (Anthropic managed)?** The project and the workspace ID both belong in the URL path, and gcloud supplies the bearer token through `Authorization: Bearer $(gcloud auth application-default print-access-token)`. The URL is:

```
https://claude.googleapis.com/v1/projects/$ANTHROPIC_GOOGLE_CLOUD_PROJECT/locations/global/workspaces/$ANTHROPIC_GOOGLE_CLOUD_WORKSPACE_ID/invoke/v1/files
```

**Using Microsoft Foundry?** Your resource name starts the host, `https://$ANTHROPIC_FOUNDRY_RESOURCE.services.ai.azure.com/anthropic/v1/files`, and the key travels as `api-key: $ANTHROPIC_FOUNDRY_API_KEY`. Foundry's is the only one of the four forms without an `Authorization: Bearer` header.

| Platform | Credential header | Workspace ID |
|---|---|---|
| Claude API | `Authorization: Bearer` | Not sent |
| Claude Platform on AWS | `Authorization: Bearer` | `anthropic-workspace-id` header |
| Google Cloud (Anthropic managed) | `Authorization: Bearer` (from gcloud) | URL path |
| Microsoft Foundry | `api-key` | Not sent |

The endpoint defines both `anthropic-version` and `anthropic-workspace-id` as optional string headers. Every form above includes the version header, and only the AWS form includes the workspace header.